A completion badge is available to students who study responsible AI collaboration on Claude Academy. The route to it is to finish the course first, at which point there is an opportunity to take a final assessment and earn the badge. The course in question is AI Fluency for students.